**`main` and `next` as pull request targets in anthropic-sdk-python**

`main` is the default branch in the public anthropic-sdk-python repository, and the default branch is the one that pull requests target. The CLAUDE.md contributor guide for the Anthropic SDK for Python states the rule as "Target the default branch, never `next`." A contributor working in the public repository therefore opens the pull request against `main` and does not choose `next` under any circumstances.